Speko's Claude marketplace plugin is connected by signing in once with OAuth. According to the listing, Google or GitHub sign-up works within that flow, and there are no API keys to paste. After this single sign-in, the connection lets Claude make phone calls, transcribe audio and narrate text through the Speko voice AI platform.